Output from a real test run is untrusted text, and with async tools on the Claude Messages API it arrives after the call was first answered as running. Label its origin and escape its angle brackets, also where an error message quotes it. Naming the work, for example the package, can help Claude distinguish one call from another, whether the call succeeded, failed or was stopped. Both measures apply to the `content` of the `tool_result`, as in this Python failure case:

```python
safe = str(error).replace("<", "&lt;").replace(">", "&gt;")
result = {"type": "tool_result", "tool_use_id": tool_use_id,
          "content": f"Error from the tests of {package}: {safe}", "status": "failed"}
```